A `wait` call that shares a response with another tool call gets no hold in Anthropic's example Python async tool loop for the Claude Messages API. The `wait` tool is what Claude calls to pause for a slow result, and holding it means delaying the answer until running work finishes. When both kinds of call appear together, the loop answers every call right away. Holding `wait` would also postpone the first result of the other tool.